Microsoft Foundry is the Claude Code deployment option that is best for Azure-native deployments. Billing is pay-as-you-go (PAYG) through Azure, and multiple Azure regions are available. Claude Code authenticates with an API key or Microsoft Entra ID. Azure Cost Management tracks cost, while RBAC (role-based access control) policies and Azure Monitor are the enterprise features.